Only one endpoint in the Zoom Phone Recordings group lacks an unsuffixed OAuth scope in the granular scopes reference of the Zoom plugin for Claude. That endpoint is "Get call recordings", whose two listed scopes are `phone:read:list_call_recordings:admin` and `phone:read:list_call_recordings:master`. By contrast, fetching a user's recordings through "Get user's recordings" is listed with `phone:read:list_recordings`, `phone:read:list_recordings:admin` or `phone:read:list_recordings:master`.